Having an Enterprise Admin API key that can open user-profile messages on Claude Platform doesn't prevent 404 errors from Anthropic's beta Safety Cases API. Three mistakes cause one: giving no ID for a message that has a user profile, giving the ID of a different user profile, and giving any ID for a message that has none. All three are fixed by matching one header to the message, present with the right ID or absent: `anthropic-user-profile-id`.